**Fetching or creating a vault: method names by SDK language**

To fetch one vault (a store of Anthropic-managed secrets in Claude Managed Agents, beta), Python and TypeScript code calls `retrieve`, whereas Go code calls `Get`. To make one, the first two languages use `create` and Go uses `New`. Python and TypeScript also have `update`, `list`, `delete` and `archive`. They offer all six methods for credentials, the secrets inside a vault. The namespaces are `client.beta.vaults` and `client.beta.vaults.credentials`, and `client.Beta.Vaults` for vaults in Go.

```
client.beta.vaults.retrieve               # Python, TypeScript
client.beta.vaults.credentials.retrieve   # Python, TypeScript
client.Beta.Vaults.Get                    # Go
```